# A pause is a record, and a sandbox is a process

Pausing an agent on a self-hosted Claude Managed Agents server changes what the server has recorded about that agent's sessions. Processes, connections, and tokens exist outside that record, and they wind down on separate schedules.

**Processes.** With the release's sandbox images, a running command usually ends at once, or within about 30 seconds if the worker still responds. Other workers can run the command to completion. A background process continues until the session's container or pod ends. Where a worker runs outside a container or pod, the process can keep going after the worker itself has ended. Stopping the sandbox is the remedy in both cases, followed by a check on whether the last tool calls took effect.

**Connections and tokens.** Git transfers through the server end within about 10 seconds. The egress gateway can go on sending credentials for 1 minute and can keep connections for 2 minutes. Stopping the sandbox ends both kinds of traffic sooner. Memory stores have the longest window: the worker's token can write for up to an hour, even after the agent reports `paused`. That case calls for all the steps to stop the sandbox and an audit of memory changes.

**The record itself.** A database restore can undo the pause. Suppose that the backup was taken at 02:00, an operator paused an agent at 09:00, and the database was restored at 11:00. The pause request is newer than the backup, so it is lost, as is any forced stop made after 02:00, and the affected agents can work again.